Captions and transcript UI are a recurring Zoom Meeting SDK topic in the forum-questions reference of the Zoom plugin for Claude, found in Anthropic's knowledge-work-plugins repository. Developers commonly ask about enabling captions, or report that they hid captions but the transcript still shows. The reference's answer pattern separates what host or account policy controls from what the SDK UI controls, and it warns that some transcript and caption behaviors are server-side policy and not fully suppressible from the SDK UI alone.